An architecture studio has no formal style guide. Its office manager, Ben, has a polished PDF portfolio, some website screenshots, and a logo, and he wonders whether any of it can teach Claude the studio's look.

All three are usable in standalone Claude Design at claude.ai/design, where Claude analyzes uploaded assets and extracts a reusable design system. It accepts four kinds of material:

- **Codebases:** a linked or uploaded repository, such as a React component library, from which Claude reads components and styles.
- **Prototypes:** screenshots, web flows, and existing design files.
- **Slide decks or documents:** even a well-designed PowerPoint or PDF that reflects the brand. Claude pulls out colors, layout patterns, and typographic choices.
- **Individual assets:** logos, color palette files, and typography specimens.

Ben uploads his files during onboarding or later from organization settings. A single source would be enough to begin.